**I've estimated for twenty years, and "matches" tells me nothing. Does rfq-to-quote show the actual figures when it checks the model?**

Yes, it is required to. At Gate 3, the estimator review in Claude for Manufacturing's rfq-to-quote skill, Claude presents the model's read-back (the value read out of the built model) against the hand calculation, with both numbers on display. The skill's own example is: "volume 1.6858 in³ (model) against 1.6858 in³ (hand calc from the drawing)". Reporting only the word "matches" is ruled out. You see the model's volume next to the volume calculated by hand from the drawing and can make the comparison yourself before confirming.